**What happens at sync time to plugin files that can't be scanned?**

*We have content scanning turned on in our Claude Enterprise org. If a plugin in our Git marketplace contains files the scanner can't handle, do members lose access to it?*

It depends on whether the plugin already exists in the marketplace. With content scanning on, a synchronization treats the two cases differently.

For an update to an existing plugin, the update is skipped if the synchronization finds the problem. The served version, meaning the version that members are given, remains what it was.

For a plugin that is new to the marketplace, the synchronization stores it, but its scan finishes as `errored`, and that result withholds the plugin from members.

The Plugins API's marketplace validation reports no error for such files, since it runs no content scan.